`strictKnownMarketplaces` and `extraKnownMarketplaces` do different jobs in Claude Code managed settings. The first is an allowlist: it decides which marketplace sources are permitted but registers none of them. The second performs the registration that puts a marketplace on a machine. The two interact, because each `extraKnownMarketplaces` entry has to pass the allowlist itself. Claude Code refuses to register a managed marketplace when its source isn't matched by the allowlist.